**Dialogue: planning one very long report with Claude Mythos 5.2**

**Ines:** I have 400,000 words of engineering logs and want a 200K-token report. Will the logs fit into Claude Mythos 5.2?

**Tomas:** Its context window is 1M tokens. On the current tokenizer, introduced with Claude Opus 4.7, that is roughly 555k words or 2.5M Unicode characters. Your logs come to about 720K tokens.

**Ines:** I had estimated 530K.

**Tomas:** You used about 750k words per 1M tokens, which describes models before Opus 4.7. The logs still fit, and you can attach diagrams, since Mythos 5.2 accepts text and images. It only writes text back.

**Ines:** And the report?

**Tomas:** That is the obstacle. The synchronous Messages API limits Mythos 5.2 to 128K output tokens.

**Ines:** What about the `output-300k-2026-03-24` beta header?

**Tomas:** It allows up to 300k output tokens on the Message Batches API, for Claude Opus 5.5, Opus 5, Sonnet 5.5, Sonnet 5, Haiku 5.5, Opus 4.8, Opus 4.7, Opus 4.6 and Sonnet 4.6. Mythos 5.2 isn't listed. Either batch the job on a listed model with that header, or have Mythos 5.2 write two halves of 100K tokens.

**Ines:** What would one half cost?

**Tomas:** Mythos 5.2 charges $8 per million input tokens and $40 per million output tokens, the same as Claude Fable 5.2. So 720K in is $5.76 and 100K out is $4.00, or $9.76. The Batch API takes 50% off both input and output, which makes it $4.88.